**Writing the drill card for a lingering pod**

A theater lighting company uses self-hosted Claude Managed Agents on Kubernetes for a cue-sheet agent. Its developer wants a one-page drill for a suspect sandbox pod that shows `Terminating`, a state in which its code can keep running.

After deciding whether to copy the session's files, since `/workspace` can go with the pod, there are seven steps:

1. List the sandbox pods and their nodes.
2. Find the session of each `Terminating` pod.
3. End the processes in each pod of your session.
4. Check that the pod no longer shows `Terminating`.
5. Force-stop the work item, the session's entry in the environment's queue.
6. Decide whether to power off the node.
7. Revoke and replace credentials.

The regular procedure for stopping a sandbox also has work-item and credential steps. Skip those two after step 7, because steps 5 and 7 cover them.